**One user message for the question and the retrieved documents**

The question and the retrieved documents travel together when an app has already searched before calling Claude. Suppose a help center search turns up "How to return an item" and "When you get your refund." The app doesn't spread them over several messages. It places the customer's question and both articles in the same user message to the Claude API, and each article gets its own `search_result` block, the format that pairs a document's text with its title and source.